Claude Console organizations and Claude Enterprise organizations are the two kinds of organization that Claude administrators manage. A Claude Console organization is for building with the Claude API, and its settings are in the Claude Console at platform.claude.com/settings/organization. A Claude Enterprise organization is for using Claude apps such as claude.ai, and its administrators manage it from Organization settings in claude.ai, at claude.ai/admin-settings.